Can Anthropic restore stored Claude data after a customer deletes the key that encrypted it? It can't. Whatever that key was protecting is beyond Anthropic's recovery once the key is gone from the customer's cloud key service. This risk comes with customer-managed encryption keys (CMEK), where the key used for certain data at rest sits under the customer's control.